A team assistant, Noor, logged a to-do against a family as a whole rather than against either spouse. When she looks up the husband and then the wife, the item doesn't show. She asks whether the advisor's meeting prep will miss it too.

The pre-meeting skill of Anthropic's Claude for Financial Advisors plugin is written to catch it. The skill pulls open CRM tasks and action items "at both grains": the household record's own items and each person contact's items.

The reason lies in how CRMs store households. A CRM household is often itself a record with its own id, and in Wealthbox it is a contact. Tasks linked to that household record are invisible to contact-only lookups, so a search limited to the individual people would leave them out.